# Questions and answers: unhappy endings in Managed Agents workflow runs

These answers concern a client that streams session events in Claude Managed Agents (beta) while the agent uses dynamic workflows. A workflow run is a piece of many-part work that the agent starts, and a run counts as open from `workflow_run.created` until `workflow_run.status_ended`.

**Where do I learn how a run ended?**
Read the `workflow_run.status_ended` event. Its `workflow_run_id` names the run, and its `result` object has a `type` field, so `event.result.type` gives the kind of ending.

**The session went idle with `budget_reached`. Does the standard loop return?**
It does not. The loop leaves on an idle only when the stop reason is `end_turn` and no run is open, and it waits through every other `session.status_idle`. Your own code has to act on `budget_reached`. A run that ends while the session is paused at its budget gets the agent's follow-up turn only after you raise or remove the budget.

**What about `retries_exhausted`?**
That stop reason means the agent gave up on an error, and it is also yours to handle. Do not count it as done. If the session returns to `running` by itself, wait for the next idle. Otherwise send a `user.message` so the agent can go on, or read each run's result from its `workflow_run.status_ended`.

**The session terminated while I still had a run marked open. Should I wait?**
No. Exit on `session.status_terminated` whether or not any runs remain open.

**Why did my custom tool result get a 400?**
The server can refuse a `user.custom_tool_result` that arrives after it archived the thread that made the call. In Python, wrap the send in `try` with `except anthropic.BadRequestError as error`, log `error.message`, and keep reading events.